"How does the agent know when to pull in the reporting instructions?" asks a student working through StockPilot, the inventory-agent exercise from Workshop W5 of Code with Claude 2026. The answer is at the top of the skill file, `agent-decomposition/.claude/skills/weekly-report/SKILL.md` in the anthropics/cwc-workshops repository. Its frontmatter, the header block between two `---` lines, holds a name and a description:

```
---
name: weekly-report
description: Structure and data sources for the weekly inventory report. Load this when the task is "weekly report", "Monday report", or "summarize inventory status".
---
```

The description does two jobs. It says what the skill contains, namely the layout of the weekly inventory report and the files it draws on. It also names three task phrasings that call for loading it: "weekly report", "Monday report" and "summarize inventory status".